**We've shipped a few video apps before, and I believe Zoom's UI Toolkit lets you pick a starting color theme and supply your own background images through config. Correct?**

Yes. Both are set in `featuresOptions`, the object in the Zoom Video SDK UI Toolkit's session config that switches features on or off. As shown in the Zoom plugin's pre-built video UI guide, `theme` takes `enable` and a `defaultTheme`, which can be `'light'`, `'dark'`, `'blue'` or `'green'`. The `virtualBackground` option takes `enable` and a `virtualBackgrounds` array, in which each object has a `url` and a `displayName`.

```javascript
featuresOptions: {
  virtualBackground: {
    enable: true,
    virtualBackgrounds: [
      { url: '/bg1.jpg', displayName: 'Office' }
    ]
  },
  theme: {
    enable: true,
    defaultTheme: 'dark'
  }
}
```